The Anthropic account team is the contact to notify about a possible compromise of a Claude Enterprise MCP tunnel. Under the shared responsibility model, sending that notice is the organization's task, and suspicion of a compromise is enough to trigger it. Exposure of both the connect token and the setup token, of a private key, or of an Owner's account are cases that call for a compromise response.